Checking compliance status, working out which tests need attention, and drafting infrastructure fixes can all be done by asking Claude, without the user leaving the place where they work. In this arrangement Claude orchestrates the security and compliance workflows, and Vanta, the security and compliance platform, stays the source of truth. That division of roles is the claim made in the marketplace listing for the Vanta plugin, which supplies these abilities.